# Questions and answers: roles and the interface of an embedded Zoom webinar

These answers follow the Meeting SDK webinars reference in the Zoom plugin, a partner-built Claude plugin in `anthropics/knowledge-work-plugins`. Zoom webinars have hosts, panelists and attendees.

**How should the interface differ by role?**

The reference recommends adjusting it. An attendee can't send video, so the video controls are hidden. The Q&A panel and the raise-hand button are shown, and unmute stays disabled until the attendee is promoted. Panelists and hosts receive full controls.

```javascript
function setupUI(role) {
  if (role === 'attendee') {
    hideElement('#videoControls');
    showElement('#qaPanel');
    showElement('#raiseHandButton');
    disableElement('#unmuteButton');
  } else if (role === 'panelist' || role === 'host') {
    showAllControls();
  }
}
```

**Which events concern a change of role?**

The Zoom Meeting Web SDK has two webinar-specific events for this, one for each direction. An invitation for an attendee to become a panelist raises `webinar-invite`, and a demotion from panelist to attendee raises `webinar-depromote`.

```javascript
client.on('webinar-invite', (payload) => {
  // Attendee invited to become panelist
});

client.on('webinar-depromote', (payload) => {
  // Demoted from panelist to attendee
});
```

**What does the reference advise when the audience is large?**

It lists four practices. Attendee video should be disabled, which is already the webinar default. Q&A should be used instead of chat, as it is more organized for large audiences. Attendees should be pre-registered for better tracking and control. A practice session should be used to verify the setup before the webinar goes live.